**What exactly goes in `tunnel_domain` for the MCP tunnel proxy on Claude Platform? I typed it from memory and now nothing routes.**

Copy it from the tunnel detail page. The value must be the exact domain assigned to your tunnel, and when it differs, the proxy logs `no route for host`. After you correct `config.yaml`, restart the proxy:

```bash
docker compose restart mcp-proxy
```

Skipping the restart is the second known cause of that same log message: editing `config.yaml` without restarting also produces `no route for host`. If the domain looks right in the file and the error persists, check whether the proxy was restarted after your last edit. MCP tunnels are in research preview on Claude Platform.